# Change Request: Roll Out "Support tools" to an Entire Slack Workspace

**Platform.** The change uses the Claude Tag API through the Python SDK. That API is in beta and available only to Claude Enterprise organizations.

**What is being granted.** Support tools is a Claude Tag Bundle: one name that covers a collection of access. A Bundle can hold things like connectors, repositories, plugins, credentials, and domains, and it may also carry instructions for Claude, though instructions are not required. Claude can work with that access in the Slack channel or workspace that has the Bundle attached.

**Current state.** The Bundle is attached to the support channel, so Claude can use it in that channel.

**Proposed state.** The Bundle gets a workspace target. The `slws_` ID below came from List Slack Workspaces.

```python
client = anthropic.Anthropic()

target = client.beta.organization.claude_tag.bundles.targets.create(
    "capp_011CZkZjLP1cWxj5EtMmdgbq",
    target={
        "type": "slack_workspace",
        "slack_workspace_id": "slws_011CZkZnWa7xPc3uJfZe5LgT",
    },
)

print(target.id)
```

**Impact on reach.** A workspace attachment extends to the workspace's channels. Claude would be able to use Support tools in public channels as well as private ones.

**Risk for the approver.** Members of a channel can use that channel's Bundles through Claude. If anything in Support tools is sensitive, reject this request, because sensitive Bundles belong only on private channels.

**Effect on live work.** Once the request goes through, Claude Tag informs sessions already running in the workspace that their access has changed.

**If the step runs twice.** A second attach of Support tools to this same workspace hands back the Bundle target, the record of the attachment, that already exists.